**Stripping `title` and `additionalProperties` from MCP schemas**

*I wrote a sanitizer that removes `title` and `additionalProperties` before declaring custom tools, figuring the API only takes bare schemas. One tool has `anyOf` at the root, which I left alone. Good?*

You have it backwards. The `input_schema` of a Claude Managed Agents (beta) custom tool accepts the JSON Schema keywords MCP servers commonly emit, and `additionalProperties` and `title` are among them, so they can stay. The root-level `anyOf` is the problem: top-level `oneOf`, `anyOf` and `allOf` are rejected. Reference keywords such as `$ref` are rejected too, wherever they sit in the schema, nested or not. Point your sanitizer at those: rework the top-level `anyOf` and inline anything referenced.